Messages API requests written for Claude Opus 4.1, Claude Opus 4.5, Claude Opus 4.6 or Claude Opus 4.7 may send headers that are unnecessary on `claude-opus-5-6`. As you migrate from any of those four models, go through the beta headers in your code and delete whichever ones Claude Opus 5.6 has no need for. The step targets unneeded beta headers only.